**Which commit does a scheduled run start from?**

The starting point is the pull request's head commit when two conditions hold: a GitHub pull request event triggered the run, and the pull request's repository is the first one in the task. In other cases, work begins on the default branch, unless the prompt says to start elsewhere. Repository order therefore matters for a task with several repositories that reacts to pull requests. Each repository is cloned again for every run. These rules govern Claude Code cloud scheduled tasks, formerly called routines, which are in research preview.